**Getting audio support for a Zoom meeting app on Ubuntu or CentOS**

Audio support on Linux calls for a different package list depending on the distribution. CentOS 8/9 takes pulseaudio and pulseaudio-utils. Ubuntu 22/23 takes those same two plus libasound2, libasound2-plugins, alsa, alsa-utils and alsa-oss. In both cases the audio setup is based on PulseAudio, as laid out for the Zoom Meeting SDK in the Linux reference that belongs to the partner-built Zoom plugin in anthropics/knowledge-work-plugins.